# Tool calls and tool results in the beta Messages API

The Claude API's beta Messages endpoint (`POST /v1/messages`) represents a tool exchange with two content block types. A `tool_use` block describes the invocation, and a `tool_result` block carries the answer to it.

## The `tool_use` block

`BetaToolUseBlockParam` has four required fields. `type` is the literal `"tool_use"`. `id` is a string matching `^[a-zA-Z0-9_-]+$`, which permits letters, digits, underscores and hyphens. `input` is a map, and `name` is a string between 1 and 200 characters long. Three more fields are optional: `cache_control`, `caller` and `toolset_name`.

```json
{"type": "tool_use", "id": "call_1", "name": "get_stock_level", "input": {"sku": "A-204"}}
```

## The `tool_result` block

`BetaToolResultBlockParam` requires only `type: "tool_result"` and `tool_use_id`, a string with the same pattern as the call's `id`. Everything else is optional: `content`, the boolean `is_error`, `status`, `cache_control` and `toolset_name`.

```json
{"type": "tool_result", "tool_use_id": "call_1", "content": "37 units in stock"}
```

When `content` is present, it takes one of two forms. The example above uses a plain string. The alternative is an array whose items may be text, image, search result, document, `tool_reference` or `browser_state` blocks.

## Toolset membership

Some tools are members of a toolset family, and both block types can name that family in `toolset_name`. On a `tool_use` block, the value is the family to which the called member belongs. On a `tool_result` block, it is the family of the paired `tool_use`. In both places the string has 1 to 64 characters and must match `^[a-zA-Z0-9_-]+$`.